# Resumable Messages: scope, models and platforms

Resumable Messages is a beta feature of the Claude API for turns that pause before Claude finishes them. A paused response can carry a resumption token, which a later request sends back to continue the same turn. The beta header is `resumption-2026-10-08`, and the SDK accepts the `resumption` parameter in its beta Messages methods.

Enabling the feature changes how other features are handled. SDK helpers, tools and message threads each have their own steps for dealing with a stop. On a request that enables Resumable Messages, the Resumable Messages rules for that stop take the place of those steps.

**Supported models**

- Fable: `claude-fable-5-2`, `claude-fable-5-1`, `claude-fable-5`
- Mythos: `claude-mythos-5-2`, `claude-mythos-5-1`, `claude-mythos-5`
- Opus: `claude-opus-5-6`, `claude-opus-5-5`, `claude-opus-5`, `claude-opus-4-8`
- Sonnet: `claude-sonnet-5-6`, `claude-sonnet-5-5`, `claude-sonnet-5`
- Haiku: `claude-haiku-5-5`

**Platforms**

The feature is in beta everywhere it is offered: the Claude API, Claude Platform on AWS, Claude Models on Google Cloud (both Anthropic managed and Google managed), Microsoft Foundry and Amazon Bedrock. Bedrock has two restrictions. AWS GovCloud is excluded, and through bedrock-runtime only InvokeModel works, so Converse cannot be used.

**Limits of SDK automation**

The SDK can resume a paused turn automatically, but three kinds of request fall outside that behavior. They are token counting, the Message Batches API, and any request on which you set `thread` yourself without using the SDK's thread helper. In the C# and Go SDKs that parameter is spelled `Thread`.